# Case study: four surprises on a new Linux workstation

Daniel set up Claude Code 2.1.323 on a new Linux machine, reusing habits from an older version. Each problem he met traced back to a change in that November 12, 2026 release.

His first step had been to duplicate the project with `cp -al`. Claude Code then refused to create a worktree, because worktree creation had been changed to reject checkouts whose `.git` folders are links or hold hard links. A git-new-workdir layout would have been refused too. A plain clone solved it.

Next, sandboxed commands could not write to a build folder he had granted. The granted path was a symlink inside a writable folder, pointing to another disk. On macOS, Linux and WSL, the Bash sandbox had begun ignoring such grants, as well as grants through a symlink to a missing path. He granted the real path.

His office network required a proxy, and he had set only `ALL_PROXY`. Organization settings and policy requests no longer used a proxy configured that way, so he set `HTTPS_PROXY`.

Finally, a session on another vendor's model filled up and failed on every turn until he ran `/clear`. Claude Code did not recognize the model ID, and the window it assumes for such IDs had grown from 200K to 1M, more than that model offered. He set the variable that keeps 200K, this time before the session filled:

```bash
export CLAUDE_CODE_DISABLE_1M_CONTEXT=1
```

The `/autocompact` command is the other control for unrecognized model IDs; it compacts the conversation earlier.